**Why a PDF of about 393 KB can overflow a 1,048,576-character limit**

A PDF far smaller than a megabyte can still produce an oversized message in a Python Claude Agent SDK app. At roughly 393 KB and up, a whole-PDF read may hit the default limit, since the tool result includes two copies of the file's base64 text. Two copies also appear when the result is a screenshot, from an MCP tool as well as from the Read tool. The limit involved is the `max_buffer_size` option, and exceeding it surfaces as `CLIJSONDecodeError`.